The beta names `compact-2026-01-12` and `context-management-2025-06-27` are not interchangeable on the Claude API. The first belongs to compaction. The second is required by the Anthropic Go SDK's two clearing edits, `BetaClearToolUses20250919EditParam` and `BetaClearThinking20251015EditParam`. Sending the compaction beta with a clearing edit is the pitfall to avoid when filling in `Betas` on `anthropic.BetaMessageNewParams`.

```go
// compaction
Betas: []anthropic.AnthropicBeta{"compact-2026-01-12"},

// clearing edits
Betas: []anthropic.AnthropicBeta{"context-management-2025-06-27"},
```